**Stopping feature-flag fetching while telemetry stays on**

To run Claude Code with each feature flag at the default built into the program, you can halt the fetching of flags. Version 2.1.319 made this possible as a step of its own, so telemetry does not have to be switched off along with it. The control is an environment variable called `CLAUDE_CODE_DISABLE_FEATURE_FLAGS`.